**What's the JSON shape of `hooks` in Claude Code's settings.json, and which handler types are valid?**

At the top level, `hooks` is an object whose keys are hook event names. Each event maps to an array of groups, and every group has the form `{ "matcher", "hooks" }`. The inner `hooks` list holds the handlers, each carrying a `type` that is one of five strings: `"command"`, `"prompt"`, `"agent"`, `"http"`, or `"mcp_tool"`.

```json
{
  "hooks": {
    "PreToolUse": [
      {
        "matcher": "Bash",
        "hooks": [
          { "type": "command", "command": "~/.claude/hooks/check-bash.sh" }
        ]
      }
    ]
  }
}
```

Here `PreToolUse` is the event, `Bash` is the matcher, and the single handler is of type `"command"`.